**Shared utilities an MCP server needs before its tools**

Before the individual tools of a Model Context Protocol (MCP) server are written, four pieces of shared code should exist. One is a client for the external API that handles authentication. The others are helpers for handling errors, formatting for responses (JSON/Markdown), and support for pagination. Claude is told to create these shared utilities during the implementation phase, Phase 2, of the mcp-builder skill, which Anthropic publishes in the anthropics/skills repository on GitHub.